**Do I have to wait for every background call before reporting one?**

*My Python async tool loop for Claude blocks until all futures finish, so one long run delays the short ones. Better pattern?*

Wait for the first to finish, with a timeout, then sweep the dict that maps each `tool_use_id` to its future:

```python
futures.wait(running.values(), timeout=seconds, return_when=futures.FIRST_COMPLETED)
results = []
for tool_use_id, future in list(running.items()):
    if not future.done():
        continue
    del running[tool_use_id]
    error = future.exception()
    if error is None:
        results.append(
            {"type": "tool_result", "tool_use_id": tool_use_id, "content": future.result()}
        )
    else:
        results.append(
            {
                "type": "tool_result",
                "tool_use_id": tool_use_id,
                "content": f"{type(error).__name__}: {error}",
                "status": "failed",
            }
        )
```

Each done future leaves `running` and becomes a `tool_result` for the Messages API, built from `future.result()` or, on error, from `future.exception()`. Unfinished calls stay in the dict for the next sweep. The `futures` name comes from `from concurrent import futures`.